**Walk me through it: our org is on Legacy ZDR on Claude Platform, and I've been asked to pilot CMEK without converting everything.**

You can adopt customer-managed encryption keys (CMEK) one workspace at a time. A key can't share a workspace with legacy zero data retention (Legacy ZDR), so the pilot workspace changes its retention. In the attach step of CMEK setup, you do three things:

1. Switch the workspace to **Standard data retention** (30 days).
2. Attach your key.
3. Accept the data retention terms.

Your other workspaces keep Legacy ZDR. Pick the pilot workspace with care, since retention can't be turned off there once the key is attached. Attaching the key to the default workspace has wider effects, because the restriction then also covers requests from people who didn't choose a workspace.